# `SandboxSettings` in the Python Agent SDK: shape and defaults

`SandboxSettings` is the Python Agent SDK type for turning on command sandboxing and setting network restrictions from code. It is a `TypedDict` declared with `total=False`, so a settings dict can include only the keys it needs.

```python
class SandboxSettings(TypedDict, total=False):
    enabled: bool
    autoAllowBashIfSandboxed: bool
    excludedCommands: list[str]
    allowUnsandboxedCommands: bool
    network: SandboxNetworkConfig
    ignoreViolations: SandboxIgnoreViolations
    enableWeakerNestedSandbox: bool
```

Three of the boolean keys start out `False`.

The first is `enabled`. Sandbox mode for command execution stays off until this key is `True`. Setting it is not enough on every machine, because the sandbox works only where the platform supports it, and a Linux host must also have tools like `bubblewrap` and `socat`.

The second is `autoAllowBashIfSandboxed`. When it is `True` and the sandbox is enabled, Bash commands are approved automatically. The `False` default applies from Python SDK v0.2.182 onward, so code that may run on an older release should write the value out explicitly.

The third is `enableWeakerNestedSandbox`, which switches to a weaker nested sandbox. It exists for compatibility.

Two keys take structured values and default to `None`. `network` accepts a `SandboxNetworkConfig` holding network-specific sandbox configuration, and `ignoreViolations` accepts a `SandboxIgnoreViolations` that selects which sandbox violations are ignored.

The remaining keys, `excludedCommands` and `allowUnsandboxedCommands`, govern commands that run outside the sandbox.